**Which connections give up on an unanswered request**

Fatima supports teams that reach models through different routes. She wants to know which Claude Code users have a dedicated timer for requests that never get response headers.

That timer is the first-byte deadline, and its coverage depends on the connection:

- **Direct Anthropic API and Claude Platform on AWS**: it runs, including through an HTTPS proxy.
- **Either of those routed through a gateway** by `ANTHROPIC_BASE_URL` or `ANTHROPIC_AWS_BASE_URL`: it doesn't run.
- **Claude apps gateway session**: opt-in, by setting `CLAUDE_STREAM_FIRST_BYTE_TIMEOUT_MS`.
- **Amazon Bedrock**: opt-in, with the variable below.
- **Google Cloud's Agent Platform and Microsoft Foundry**: it doesn't run.

```bash
export CLAUDE_ENABLE_BYTE_WATCHDOG_BEDROCK=1
```

Where the deadline doesn't run, Fatima can set `API_TIMEOUT_MS` to a positive value under `300000` to retry an unanswered request in less than 5 minutes. It must stay above the longest header wait and non-streaming request she expects.